App Attest setup, which enables an iOS or macOS app to call the Claude API from the device, requires the Apple Developer Team ID and the admin role in the Claude Console organization. The steps run in this order:

1. Add the **App Attest** capability to the app target under **Signing & Capabilities** in Xcode.
2. Create an app integration at `platform.claude.com/keys/app-integrations`.
3. Copy the client ID from the integration's **Overview** tab.
4. Pass it to `.appAttest(clientID:)`.

The last step uses the Claude for Foundation Models Swift package, a beta that requires the OS 27 betas.